Last week Rafael, a data journalist, built an interactive chart while chatting on claude.ai. Yesterday he had Claude Code publish a page of election-turnout figures from his terminal session. Now he is hunting through old chats and shell history, assuming the two live in separate places.

Both are artifacts, and he can look in one place. A Claude Code artifact is a live, interactive web page that Claude Code publishes from a session to a private URL on claude.ai. Artifacts created from Claude Code appear in the same gallery as artifacts created in claude.ai conversations.

Rafael can open that gallery and find the turnout page from Claude Code next to the chart from his chat. If he then wants to share the Claude Code page with his editor, the sharing options depend on his plan.